An ID that begins with `memstore_` refers to a memory store, while an ID that begins with `mem_` refers to one memory, a text document inside such a store. Updating a Managed Agents memory on Amazon Bedrock (a beta feature of the Claude API) requires both values in the URL, the store first and the memory second:

```bash
https://bedrock.$AWS_REGION.amazonaws.com/anthropic/v1/memory_stores/$MEMORY_STORE_ID/memories/$MEMORY_ID
```

The `memstore_...` value goes in the path parameter `memory_store_id`, and the `mem_...` value goes in the path parameter `memory_id` of the Update a Memory endpoint.